A fabricated pulmonary consult, carrying the banner "SYNTHETIC SAMPLE — NOT A REAL PATIENT" on its first line, serves as example material for a tool that pulls structured fields out of clinical notes. No actual person is described: the patient, the doctors and every number were made up. This document is the file `sample-note.md`, kept in the folder `plugins/healthcare/skills/clinical-note-extract/assets/` of anthropics/healthcare on GitHub, and it ships with Anthropic's clinical-note-extract skill.